A Go program that gives Claude tools has to send messages, run whichever tools Claude requests, add the results to the conversation and repeat until a final response arrives. Go developers don't have to write that loop by hand, because `anthropic-sdk-go`, Anthropic's SDK for Go, includes helper functions that run it automatically and that also cover defining the tools. These are the SDK's tool helpers: the `toolrunner` package for building each `BetaTool`, and `BetaToolRunner` for driving the exchange.